**The `agent-proxy-ca` and `agent-proxy-tls` Secrets**

`agent-proxy-ca` and `agent-proxy-tls` are the Kubernetes Secrets that hold the interception certificate authority (CA) and TLS files in the example deployment of Claude Code's self-hosted Agent Proxy (public beta). First confirm both pod conditions: apart from the cluster's own controllers and administrators, nothing else reads the proxy's secrets and nothing else changes it. Then, from the CA script's `DEST` folder, run:

```bash
kubectl --context '<context>' -n agent-proxy create secret generic agent-proxy-ca --from-file=interception-ca.pem
kubectl --context '<context>' -n agent-proxy create secret generic agent-proxy-tls --from-file=tls.crt --from-file=tls.key
```

Replace `<context>` with the cluster's context. Once both exist, delete `interception-ca.pem` and `tls.key`, and keep the `.crt` files.